The Anthropic SDK's tool runner doesn't support async tools, the Messages API feature in which an application answers a slow tool call with a `tool_result` whose `status` is `"running"` and delivers the outcome later. It fails in two ways. When Claude calls the wait tool, the runner replies with its unknown-tool error, such as `Error: Tool 'wait' not found`. A tool function registered with the runner also can't return a running result. Developers who want async tools therefore write their own tool loop and call the Messages API directly.